# How to create a Verification Portal enrollment link with the Python SDK

An enrollment link sends one of your end customers to Anthropic's Verification Portal, where they connect their user profile to their own Anthropic organization. These steps use the Claude API endpoint `POST /v1/user_profiles/{id}/action_urls`. Claude Platform on AWS uses a different endpoint, and this one isn't available on Microsoft Foundry.

**1. Have the user profile ready.** A user profile is what lets Anthropic separate one customer's traffic from yours and from everyone else's, so that a ban or restriction can target only that profile. You send its ID with each request you make on the customer's behalf. Create the profile first, because a link can only be made for one that exists.

**2. Wait for the customer to ask.** Links last roughly an hour, so generate one at the moment of need, such as a button click in your product.

**3. Make the call.** The profile ID goes in the path, and `action.type` in the body is `enroll_end_user`:

```python
client = anthropic.Anthropic()

action_url = client.user_profiles.action_urls.create(
    "uprof_011CZkZCu8hGbp5mYRQgUmz9",
    action={"type": "enroll_end_user"},
)

print(action_url.url)
```

**4. Read the response.**

```json
{
  "type": "user_profile_action_url",
  "url": "https://portal.anthropic.com/enroll?enrollment_token=...",
  "expires_at": "2026-03-15T11:00:00Z"
}
```

The link stops working at `expires_at`. Pass `url` along exactly as returned. Its format can change, so neither parse it nor assemble one by hand.

**5. Handle a `404`.** This status has two possible causes: the profile ID can't be found, or your organization isn't enabled to create enrollment links. Verify the ID before concluding that the feature is off.